`/plugin-dev:create-plugin`, the guided workflow in Anthropic's plugin-dev plugin for building Claude Code plugins, tells Claude to wait for the user at five decision points:

1. After Phase 1: confirm the plugin's purpose.
2. After Phase 2: approve the component plan.
3. After Phase 3: proceed to implementation.
4. After Phase 6: fix issues or proceed.
5. After Phase 7: continue to documentation.